**Q: We use Claude Platform on AWS. I figured fetching a vault credential still goes to api.anthropic.com. Is that so?**

On Claude Platform on AWS, the request goes to a regional AWS host instead. The URL for the beta Retrieve a Credential call is:

```
https://aws-external-anthropic.$AWS_REGION.api.aws/v1/vaults/$VAULT_ID/credentials/$CREDENTIAL_ID
```

`$AWS_REGION` is your AWS region, `$VAULT_ID` is the vault containing the credential, and `$CREDENTIAL_ID` is the credential to retrieve. The path after the host matches the one used on `api.anthropic.com`, and the sample AWS request sends the same two Anthropic headers:

```
anthropic-version: 2026-10-21
anthropic-beta: managed-agents-2026-04-01
```

Authentication differs too: the AWS sample signs the request with SigV4 and AWS credentials, and adds an `anthropic-workspace-id` header.